Level of detail and arrival time both vary by model when the Claude API condenses Claude's reasoning. On timing, the text either streams during thinking or appears after the reasoning finishes, depending on which model handles the request. On detail, an opening of a few lines richer than everything after it is characteristic of Claude Haiku 4.5, Claude Opus 4.5, Claude Opus 4.6 and Claude Sonnet 4.6. The text in question is the thinking summary, produced by `display: "summarized"`.